Reading the request logs of a PHP restaurant-review summarizer, an engineer notices that the pauses between repeated Claude calls differ in length. He wants to know what decides whether a failed call is repeated and how long the wait is.

Two response headers steer retries in the Anthropic PHP SDK. The first is `x-should-retry`, whose value is `true` or `false`. If a response includes it, the SDK obeys that value instead of going by the status code. A status from the usual retry list, such as 429 Too Many Requests, is therefore not retried when the header says `false`.

The second header, `retry-after`, governs timing. Between attempts the SDK waits as long as it specifies, or else uses a short exponential backoff, meaning waits that grow with each attempt. By default there are at most two retries, or three attempts altogether.